**Q: Smallest font sizes for charts in Anthropic's Data Analyst plugin? I assume 8pt labels are fine when space is tight.**

An 8pt label falls below the limit. The data-visualization skill in the Data Analyst plugin, published in the GitHub repository anthropics/knowledge-work-plugins, sets a minimum text size of 10pt for labels and 12pt for titles. Both numbers belong to its general accessibility guidance, and both are minimums, so larger text is allowed. The skill's own matplotlib style setup meets them, with values such as these:

```python
plt.rcParams.update({
    'axes.titlesize': 14,
    'axes.labelsize': 11,
    'xtick.labelsize': 10,
    'ytick.labelsize': 10,
})
```

Its accessibility checklist for use before sharing a visualization also asks whether the text is readable at standard zoom level.